**Q: Can a science plan from Anthropic's lesson-plan skill just roll everything into one tidy objective?**

It cannot. The `k12-lesson-plan-creation` skill requires three-dimensional learning targets, with each dimension stated separately and its framework name spelled out. Merging them into a single vague objective is ruled out. Each dimension has its own sentence frame:

- Science and Engineering Practice: "Students will [practice verb] to [purpose]"
- Disciplinary Core Idea: "Students will understand that [specific content idea]"
- Crosscutting Concept: "Students will apply [named concept] to [specific use]"

These targets form the second of the seven sections in a science plan, and the rule applies in every grade band.